**`/model` as the replacement for the advisor**

The `/model` command in Claude Code chooses the session's main model, and it is Anthropic's recommended alternative to the deprecated advisor tool. The advisor pairs the main model with a second, typically stronger model that Claude consults at key moments, and it turns off in January 2027. Claude Code has been optimized to run without it, so the recommendation is to pick a single strong model:

```
/model
```